`autoCompactWindow` became available for Claude Code subagents in version 2.1.296, released October 9, 2026. It was added in two places: the frontmatter of a subagent and the definitions passed with `--agents`. Setting it lets that subagent auto-compact, meaning compact its conversation automatically, at an earlier point than the window that the main conversation uses.